**Do the two Claude for commerce agents draw on one common pool of skills?**

They don't. Each agent in the open-source Claude for commerce blueprint has its own set of five skills, matched to who it serves.

The shopping agent, which customers use in your app, loads its skills on demand:
- search and discovery
- purchase research
- planning toward a goal
- customer care
- memory and personalization

The merchant agent, which supports the people running the store, has:
- performance insights
- inventory and operations
- catalog and listings
- pricing and promotions
- marketing campaigns

A return question from a shopper therefore falls under customer care, while a seller's request for a discount idea falls under pricing and promotions.